A graduate student writing about how software companies judge new AI releases wants a real example of someone who does this for a living. Anthropic published one on July 17, 2026: the customer story "Working at the frontier: How Cursor knew Claude Fable 5 was ready for the hardest 1% of problems." It profiles Nate Schmidt, an engineer at Cursor, which makes an AI coding agent. Schmidt works on evals, meaning tests of model performance, and on model behavior. His job is to evaluate frontier models on long-running, real-world engineering problems. He studies how models succeed, how they fail, and what makes a developer quietly switch away from one mid-task. Colleagues and customers come to him when they want a read on a new release.